An agent for a sports-statistics site reaches its MCP server and installs packages without trouble, yet it cannot read a league's results page. It runs on Claude Managed Agents in a cloud environment with `limited` networking, with `allow_mcp_servers` and `allow_package_managers` both on. The developer expected those switches to widen web access as well.

They do not. Since October 7, 2026, `web_search` and `web_fetch` in such an environment follow `allowed_hosts`, and neither `allow_package_managers` nor `allow_mcp_servers` adds any hosts for these two tools. To let the agent search or fetch the league's site, the developer adds its host, for example `results.example.com`, to `allowed_hosts`. That step has a side effect to weigh before saving: a host in `allowed_hosts` is also open to the sandbox, so what the agent runs there can reach it too.